**`json_decode()`, `JSON.parse` and `parse_output()` compared**

These three calls read a raw-schema structured output, a Claude response that follows a JSON schema sent with the request. `json_decode()` in PHP and `JSON.parse` in Ruby operate on text, so the code first locates the text block in the response content. `parse_output()` in the Claude Rust SDK is called on the response itself.

```php
$textBlock = array_find($message->content, static fn ($block): bool => $block instanceof \Anthropic\Messages\TextBlock)
    ?? throw new \RuntimeException('Expected a text block in the response.');
$contact = json_decode($textBlock->text, associative: true);
```

```ruby
text = response.content.find { it.type == :text }.text
contact = JSON.parse(text)
```

```rust
let contact: Value = response.parse_output()?;
```